**Worked example: laying out a coin-total task under the `k12-lesson-plan-creation` rules**

Suppose a worksheet for an elementary class asks students to find a coin total and then explain in writing how they found it. The output contract of the `k12-lesson-plan-creation` skill (`references/output.md` in anthropics/k12-teacher-skills) settles each layout choice.

1. **The computing part gets open space.** Math work space is left blank, because computing, drawing and partitioning need a blank surface. An answer entered in a table cell, on a number line or on a graph needs no lines either.
2. **The explanation gets lines.** A math question that asks for a written explanation is lined like any other writing task. The rule of thumb is ruled lines for K–5, and younger writers need more room.
3. **The sentence support goes beside the explanation.** A sentence support is a starter or fill-in frame, and it belongs on the task with the hardest writing move, here the explain-why, rather than in one bank repeated across problems. The number-only answer needs no support. If the students are K-2 or multilingual learners, every composed-sentence task gets one.
4. **The task stays whole.** The prompt, whatever it works from, its supports and its answer space all sit together on one page. If the prompt says "jot it in the table below," that table is on the page, and any reference table uses the same numbers as the problems it supports. An exit ticket collected separately prints as its own piece.
5. **The total is checked by working it.** The skill tells Claude to verify each computation, so the coin total, the answer key and any worked example produce the numbers the materials state.
6. **The teacher note is finished prose.** It reads as complete sentences, and a predicted error names one specific wrong answer that a real student would produce.